A session's inference geography must be allowed by its workspace for messages to be accepted in a Claude Managed Agents (beta) session with async tools. When the workspace doesn't allow it, a `user.message` event gets status 400, and an answer to a call might get the same error. The fix is to allow the geography again. Until then, you can still interrupt the agent.